Halfway through moving a live wine-pairing assistant to a new homepage, the developer must board a flight, and the ownership check hasn't passed. He fears that closing the window means starting over with a different DNS value.

He can close it. For a Linked billing app, part of the Claude Platform OAuth beta, **Not proven** means that the DNS change hasn't taken effect, which can take up to 48 hours. Later he makes the same edit again, and the Claude Console gives him the same TXT record until it expires. Someone who was publishing would click **Publish app** again. A record works for 30 days from when the Console first displays it. If **Check** says that the record has expired, he clicks **Get a new record** and adds that new record at his DNS provider.